**Timeline of a Research Only session with one failed step**

This timeline follows a hypothetical researcher who uses the clinical-trial-protocol-skill from the anthropics/life-sciences GitHub repository to look into trials similar to a drug idea. Each entry describes what the skill instructs Claude to do in Research Only Mode, which runs Steps 0-1 only.

**Step 0 begins.** Claude collects information about the drug. The instructions for Step 1 stay unread, because the skill uses lazy loading: a subskill file, which holds one step's instructions, is read only when that step is about to execute and never in advance.

**Step 1 becomes due.** Claude now reads `references/01-research-protocols.md` and follows it. Step 1 comes after Step 0, since the skill forbids running steps in parallel. The same rule keeps Steps 2, 3 and 4 in order during protocol development.

**Step 1 returns an error.** Claude displays the subskill's error message and asks "Retry step? (Yes/No)". The researcher answers Yes, so the step is re-run. A No would have saved the current state and exited the orchestrator that runs the workflow.

**Step 1 completes.** Claude reads the waypoint files, where the skill stores its data, and generates a well-formatted markdown summary of the research.

**The summary is saved.** It goes to `waypoints/research_summary.md`, and a completion message presents the key findings.

**The session closes or extends.** The researcher is offered a choice between continuing with the full protocol and exiting.